**Q: What does the Zoom scope `crc:read:admin` actually give my app? I found the name but nothing about which calls go with it.**

`crc:read:admin` is a classic OAuth scope for Zoom's Conference Room Connector (CRC). Its description reads "View and manage CRC configuration", and it has a single associated API: Get participant identifier code.

The entry appears in the classic OAuth scopes reference that ships with the Zoom plugin's oauth skill, under `partner-built/zoom-plugin` in the GitHub repository anthropics/knowledge-work-plugins. That reference gives developers.zoom.us/docs/integrations/oauth-scopes/ as its origin and lists each scope with a short description and its associated APIs. Although this description includes the word "manage", Get participant identifier code is the only API listed for `crc:read:admin`.